Priya runs a small bakery and has started asking an AI chatbot about supplier contracts, oven repairs and holiday staffing. She uses it daily, but she has never stopped to think about how far she should rely on it, and she has no time for a long course between the morning bake and the lunch rush.

Claude Academy has a tutorial that suits her schedule. "Can you trust what AI tells you?" is a video that runs 5 minutes, and its subject is how much to trust the answers that an AI gives. Priya can watch it at https://academy.claude.com/tutorials/can-you-trust-what-ai-tells-you during a coffee break. In those 5 minutes, the video covers two ways that AI answers go wrong, hallucination and sycophancy, and how to set her own level of scrutiny.